Contact Manager for GoHighLevel, MakeBox AI's plugin in the Claude marketplace, includes one connector and seven skills. The connector is named Makebox Ghl and connects to `mcp.makebox.ai`. Each skill comes with a description of its task and when to use it. The seven are `add-contacts`, `change-many-contacts`, `contact-card`, `fill-empty-fields`, `find-contacts`, `find-duplicates` and `more-gohighlevel-tools`.